**Q: We're moving from API keys to federation on Claude Platform. I set `ANTHROPIC_API_KEY=""` in our config so the SDK will skip it. Is that enough?**

Remove the variable instead of blanking it. The Anthropic SDK resolves credentials through a precedence chain, and a variable set to an empty string can still occupy its slot in that chain.

This matters here because `ANTHROPIC_API_KEY` and `ANTHROPIC_AUTH_TOKEN` rank above the federation settings and override Workload Identity Federation (WIF), the exchange of an identity provider's JWT for a short-lived Anthropic token, entirely. When migrating from API keys, unset both:

```bash
unset ANTHROPIC_API_KEY
unset ANTHROPIC_AUTH_TOKEN
```

Treat any other credential variable you no longer use the same way.